**Q: Once the user hits send, do I just concatenate their question onto the context string I cached?**

The Claude Cookbook's speculative prompt caching example (May 15, 2025, Python, `claude-sonnet-5-5`) doesn't edit the context text. It deep-copies `initial_message`, the user message whose first text block holds the large context and carries `"cache_control": {"type": "ephemeral"}`. Then it appends the question to `content` as a separate text block:

```python
full_message = copy.deepcopy(initial_message)
full_message["content"].append(
    {"type": "text", "text": f"Answer the user's question: {user_question}"}
)
```

The result is one user message with two blocks: the context marked for caching first, and the question after it. Because `copy.deepcopy` makes an independent copy, `initial_message` stays unchanged. The request is then sent with `messages=[full_message]`.